**I wrapped my call in try/except to catch declined prompts, but no exception is ever raised. How do I detect them?**

A decline isn't an error in the Claude Messages API. Safety classifiers return it as a normal HTTP 200 response whose `stop_reason` is `refusal`, meaning Claude declined to generate a response. Error handling won't see it, so inspect the field on the successful response. In the Anthropic Python SDK:

```python
client = anthropic.Anthropic()
response = client.messages.create(
    model="claude-opus-5-6",
    max_tokens=1024,
    messages=[{"role": "user", "content": "[Unsafe request]"}],
)

if response.stop_reason == "refusal":
    print("Claude was unable to process this request")
```

Inside that branch you can rephrase or modify the request, or retry it on another Claude model.